A user of the Regulatory Counsel Plugin may have a finished configuration left at the old cache path, `~/.claude/plugins/cache/claude-for-legal/regulatory-legal/*/CLAUDE.md`. If that file is populated (free of `[PLACEHOLDER]` markers) and nothing exists yet at `~/.claude/plugins/config/claude-for-legal/regulatory-legal/CLAUDE.md`, Claude is instructed to copy it forward and report to the user what was migrated. The instruction is part of the first step of the `cold-start-interview` skill in the `regulatory-legal` plugin of anthropics/claude-for-legal.